**Anatomy of a call to the wait tool**

The wait tool of async tools on the Claude Messages API is called the way any application-run tool is called. The response has `stop_reason` set to `tool_use` and includes a block like this:

```json
{ "type": "tool_use", "id": "toolu_02", "name": "wait", "input": { "timeout_seconds": 120 } }
```

A model such as `claude-opus-5-6` can set `timeout_seconds` to limit this one wait, or leave it out. The API takes no action on the number.